The Canva Connect API reference, `canva-api.md`, belongs to the canva-creator skill in Anthropic's small-business plugin, which is published in the GitHub repository anthropics/knowledge-work-plugins. Its error table lists five codes for Claude to handle when calling Canva: `PERMISSION_DENIED`, `DESIGN_NOT_FOUND`, `AUTOFILL_FIELD_NOT_FOUND`, `RATE_LIMIT_EXCEEDED` and `JOB_FAILED`. Each code is paired with a short meaning and an instruction on what to do next.